**Q: When does the On-Call Kit's test-failure example page someone, and how long should I wait on a revert before rethinking?**

The Escalation part of `test-failures.md`, a fictional worked example in Anthropic's On-Call Kit, separates two cases. Failures that are broad and block merges are a page-severity incident per `ONCALL.md`. A single-test flake gets a business-hours ping to the owning team, not a page. For filter or config reverts, the expected resolution window is about 30 minutes. If the executed count, meaning the number of tests that actually ran, hasn't recovered by then, the example treats the hypothesis as wrong. Triage then goes back to the first checks "with the skip-set ruled *in* rather than out".